**Q: I'm following the Claude Cookbook's expense-agent tutorial. Without Programmatic Tool Calling, in what order does the agent fetch things?**

The Programmatic Tool Calling (PTC) tutorial, published November 24, 2025, first runs a baseline agent with traditional tool calling, where tool results go back through the model between steps. It is written in Python, uses `claude-sonnet-4-6`, and is asked which engineers exceeded their Q3 travel budget.

In the recorded run, the first API response called `get_team_members` with `{"department": "engineering"}`. Once that list came back, the second response requested Q3 expenses for all eight engineers at once, with eight `get_expenses` calls covering ENG001 through ENG008. The third response moved on to `get_custom_budget`, which checks whether an employee has an exception to the standard $5,000 quarterly limit.